**Q: A workflow run I never okayed just started in my Claude Managed Agents session. How do I see what it is, and how do I kill it?**

Look for the `workflow_run.created` event on the session's event stream. In Claude Managed Agents (beta), a workflow run is the execution of a program that the agent wrote to run many agents. As the run starts, this event gives you its name, its description and its phases, which are the run's named stages.

To end the run, ask the agent to stop it. That approach applies to any run, whether you approved it or not. Unapproved runs are possible because no approval step exists: the agent writes the workflow and starts it in the same turn.